A platform engineer at a logistics company notices homemade scripts sending model requests through the endpoint he set up for his developers' Claude Code sessions. He wants that endpoint to turn such scripts away.

The Claude apps gateway has a setting for this. In the `managed` section of `gateway.yaml`, he places `require_loaded_settings: true` beside `policies`:

```yaml
managed:
  require_loaded_settings: true
  policies:
    - match: {}
      cli:
        env:
          CLAUDE_CODE_GATEWAY_HINT_HEADERS: "1"
```

The gateway then answers `403` to model requests that lack a header Claude Code sends once it has loaded the organization's managed settings. It needs at least one policy with Claude Code settings, and Claude Code v2.1.340 or later on every gateway replica. Client updates and the variable shown above should be rolled out before the setting is turned on.

This rejects most other programs, not all of them: a program that copies the header gets through.